**Q: What format does a self-hosted Claude Managed Agents deployment use when it asks my authorization server for a token?**

It sends a workload authorization grant, the signed credential that the deployment trades for an access token to an MCP server. The grant is a JSON Web Token (JWT), and it arrives under the JWT bearer grant type defined in RFC 7523. Two parameters accompany it: `resource`, which names the MCP server, and `scope`, which says what access is requested.

The JWT's `typ` header is `oauth-wag+jwt`. That value follows the Workload Authorization Grant draft specification (draft-carleton-workload-authz-grant), and your authorization server should confirm it on every grant that it receives.